A successful Claude response on Amazon Bedrock does not prove that Enterprise Frontier Safeguards (EFS) applied, because a request naming no project can go through without EFS and raise no error. Profile mistakes are visible: when the user profile is absent, or isn't the one linked to the project, the call fails with a 400. A platform serving end customers therefore puts both the customer's project ID and its linked user profile ID on every EFS request, and directs it to `bedrock-runtime` in the Region of that project.